Some Model Context Protocol (MCP) tools need no input at all, such as one that returns the current server time. Having no parameters does not allow the server to omit the parameter schema, which the 2026-07-28 `Tool` interface requires for every tool. A tool like `get_current_time` meets the requirement with a minimal object schema, supplied as its `inputSchema`:

```json
"inputSchema": { "type": "object", "additionalProperties": false }
```